**Q: Our product has a support chat and a nightly report generator, both on the Claude API. Must they share one model to keep things fast?**

No. Separate kinds of traffic can run on separate Claude models, so the support chat and the report generator can each use whichever model does best on its own eval. The rule to follow applies at a smaller scale: choose the model once per conversation and keep it until that conversation ends. A support chat that opens on one model should stay on that model through its last turn. Switching partway starts the prompt cache over and, for many pairs of models, drops the thinking the earlier model produced. If a single chat needs more or less work on certain turns, adjust effort, the setting for how many tokens the model spends.